`global.` and `us.` are examples of inference profile prefixes, which go in front of the base model ID when calling Claude on Amazon Bedrock's `bedrock-runtime` endpoint. Prefix and base ID together form an inference profile ID:

```text
global.anthropic.claude-opus-5-5
```

The requirement spans both ID formats. Dateless models of the Claude 4.6 generation and later need a prefix on this endpoint, and so do earlier models with dated IDs such as `anthropic.claude-haiku-4-5-20251001-v1:0`.